Claude Fable 5.1 introduced per-message `effort`, turn-scoped system messages using `clear_at`, progress updates through `thinking.display: "updates"`, and content provenance. It is now the previous Fable, still served on the Claude API under the ID `claude-fable-5-1`, while `claude-fable-5-2` is preferred for new work. Priority Tier is not available for Claude Fable 5.1.